**`relaunchEnforcementHours` set to `0`**

`relaunchEnforcementHours` set to `0` makes Claude Desktop skip the waits before its automatic relaunch after a bootstrap server's configuration change, and it leaves users no time to finish.

```json
{ "relaunchEnforcementHours": 0 }
```

Otherwise, version 20.12914.0 or later waits up to six hours for a command running in the foreground of a Terminal tab, an upload, unsaved work in an artifact, and an import or export. On a Mac it can wait up to six more hours for a locked keychain. Time in which the device sleeps doesn't count, and the changed settings wait as long.